### The buttons are only HTML, so does "beta" even apply to them?

*A teammate says the Claude buttons are just a link plus CSS, so we can treat them as generally available. True?*

No. The Claude sign-in button and the Linked billing button ("Link your Claude organization") belong to Claude Platform OAuth, and Claude Platform OAuth is a Beta Service, meaning prerelease software. Two warnings come with that status. Its endpoints, parameters and behavior can change during the beta, and it might not be suitable for production use.

Each button links to a route on your back end that starts a sign-in or a Linked billing approval (`/auth/claude` and `/claude/billing/link` in Anthropic's samples). Simple markup doesn't take those features out of the beta.